Three automatic retries seemed like a safe net for an aquarium-care chatbot on `claude-opus-5-6`. Whenever a reply comes back blank, the backend puts that reply into the history and calls again. The extra attempts bring no new text.

The blank replies from the Claude Messages API carry `stop_reason: "end_turn"`, meaning Claude finished its turn. Sending a completed or empty response back with nothing added doesn't help: Claude already determined that it's done, so it remains done.

Something has to change first. The developer should remove any text blocks that come immediately after tool results, a common cause of empty replies. If blanks persist, the last resort is a continuation prompt in a new user message, shown here in Python:

```python
messages.append({"role": "user", "content": "Please continue"})
```

That prompt isn't for cases where an async tool call is still running; the async tools procedure for empty responses covers those.